Claude Opus 5.6 (`claude-opus-5-6`) writes long summaries when it handles an on-demand compaction request, the Claude API beta (`compact-2026-09-04`) that summarizes a conversation when the application asks. On this model, `max_tokens` for that request should be at least 16,000. At the `xhigh` or `max` effort level, the recommended minimum rises to 64,000, and the response should be streamed. The Python call below uses the 16,000 setting, with `history` holding the conversation's messages.

```python
response = client.beta.messages.create(
    model="claude-opus-5-6",
    max_tokens=16000,
    betas=["compact-2026-09-04"],
    messages=history,
    compaction={"type": "summarize"},
)
```